How long a sign-in session lasts in Claude Desktop can be set by an administrator with a single whole number. In a local JSON file or bootstrap remote configuration, that number is the `sessionLifetimeSec` field of the `inference` object:

```json
{
  "inference": {
    "sessionLifetimeSec": "<integer>"
  }
}
```

Plist and registry deployments carry the same value under the MDM key `inferenceSessionLifetimeSec`. The release that brought this setting was Claude Desktop v1.14271.0, dated 2026-06-18.